**Why a Bedrock agent response shows more tool settings than were sent**

Settings left out of a Create Agent request to the Claude Managed Agents beta on Amazon Bedrock come back with their default values supplied. The memory toolset's per-tool list does not grow, though: a request of `{"type": "memory_toolset_20261030"}` alone yields an empty `configs` array, and any overrides that were submitted return in their original sequence. All of this appears in the `tools` field of the agent object.